**I was going to mirror our regional structure for Claude Enterprise groups, about 15 of them. Good plan?**

I'd change both the basis and the count. Groups work best when they reflect job function and distinct usage patterns, not org chart boxes. "Engineering" and "Sales" are more useful for managing consumption than "North America" and "EMEA." Functional groups also improve smart reports, which show what a group's spend is producing, because a report scoped to a team yields findings specific enough to act on.

Fifteen is too many. Beyond 8–10 groups, management becomes hard. Begin with 4–6 and split a group only when its members' usage patterns clearly diverge.